A museum kiosk runs a Python script in which visitors ask one question after another about an exhibit. The developer wants each call to carry just the latest question, with as little code as possible.

The Python SDK's helper for message threads does this. Message threads are a Messages API beta that briefly keeps a conversation on the server, and the helper adds the beta header itself.

```python
client = anthropic.Anthropic()

thread = client.beta.messages.thread(
    model="claude-opus-5-6",
    max_tokens=1024,
    cache_control={"type": "ephemeral"},
    system="You are a museum guide. Keep replies short.",
)

thread.send({"role": "user", "content": "What is amber?"})
second = thread.send({"role": "user", "content": "How does it form?"})

for block in second.content:
    if block.type == "text":
        print(block.text)
```

Constructing the helper sends no request. The first `send` creates the thread and the second continues it. Each returns an ordinary message whose `content` blocks are read as usual, and `cache_control` optionally requests prompt caching.